A manufacturing team is moving its log-analysis agent from a hosted container to a server beside the factory's data. The engineer wonders what will actually run the shell commands and file operations once Anthropic no longer operates the container.

In Claude Managed Agents, the provider of the built-in tools depends on the environment type. A `cloud` environment gets them via `agent_toolset_20260401`. In a `self_hosted` environment your worker supplies them. The worker is the process on your side that takes work from Anthropic's queue and executes tool calls.

There are three options: the default set that comes with `EnvironmentWorker` (available in the Python, TypeScript and Go SDKs), the `beta_agent_toolset(env)` helper, or the fixed set included in the `ant` CLI worker. For this team, running `EnvironmentWorker` with its defaults or `ant beta:worker poll` provides the built-in tools on the factory server, while the agent loop stays on Anthropic's orchestration layer.